**I'm sketching a classifier hierarchy on a whiteboard for our Claude API ticket router. What might go in the top row, and what hangs under it?**

One sample layout has three top-level categories, each with its own sub-classifier that refines the first decision:

| Top level | Subcategories |
|---|---|
| Technical Issues | Software Installation, Hardware Troubleshooting, Network Connectivity, and others |
| Billing Questions | Invoice Clarification, Payment Processing, Refund Requests |
| General Inquiries | Product Information, Order Status, Partnership Opportunities, and others |

A ticket asking where a shipment is would first be sorted into General Inquiries, and that branch's sub-classifier would then label it Order Status. This structure is an option for 20+ intent categories, and chaining classifiers can increase latency.